**What else is accepted with Anthropic's Commercial Terms of Service**

Agreeing to Anthropic's Commercial Terms of Service covers more than the terms themselves. For commercial products like the Claude API and Claude for Work, that same acceptance extends to an addendum that is built into the terms automatically: Anthropic's Data Processing Addendum, or DPA. A customer asking how to sign the DPA therefore accepts it by accepting the Commercial Terms. Where Claude is used through a third-party platform or service provider, the third-party platform's terms of service are what govern that use.